**Q: Can I kick off Step 4 of the clinical trial protocol skill and walk away? And why does it only write part of the protocol?**

Plan to be present. In Step 4 (operations and statistics) of Anthropic's clinical-trial-protocol skill, from the anthropics/life-sciences repository, the sample size calculation is interactive and requires user input: the subskill asks you for statistical parameters and then runs the calculator script, `scripts/sample_size_calculator.py`.

As for scope, the subskill stays within token limits by generating only Sections 8-11, which it writes to `waypoints/04_protocol_operations.md`. The earlier sections come from Steps 2 and 3, and Step 5 concatenates everything into the final protocol.